**`Fast mode is on for this thread.` with no model named**

This short reply to Claude Tag's `!fast` command needs a second look when the session was on a non-Opus model such as Sonnet. Fast mode runs on Opus models, so Claude normally switches such a session and names the new model in its reply. If the reply stops at `Fast mode is on for this thread.`, the switch didn't happen. The session retains its model, and replies on it continue at standard speed. Having no Opus model among the models you can use is one cause.